**Design note: scoring scheme for a database-cleanup agent eval**

Context: an agent built on the Claude API tidies test databases and writes a report of its changes. This note records how the eval's grader, the function that turns each run into scores, is laid out.

**Separate metrics.** The report gets three atomic scores, `{correct, formatted, concise}`, instead of one blended number. Independent properties scored apart are more reproducible, easier to calibrate and diagnostic, since a drop shows which property slipped. Where an LLM judge does the scoring, each property gets its own judge call, which is the preferred arrangement.

**Two kinds of aggregation.** The report metrics describe typical-case quality, so they use the mean. Deleting data that should have been kept is rare and high-stakes, and a mean would dilute it with easy cases. That check uses fail-on-any: one wrongful deletion fails it. Worst-case aggregation suits such behaviours too, as it does other irreversible actions.

**Penalties sized against the reward.** An early draft gave 1 point for a finished cleanup and took 0.5 for each failed query. An agent that stumbled three times and then succeeded scored -0.5, below the 0 earned by an agent that touched nothing. Whenever the cost of trying outweighs the reward for success, the degenerate "do nothing" policy becomes optimal, so the penalties were reduced.

**Long reports.** The grader has to cope with the longest output the model might produce without truncating it, timing out or crashing. If it does crash, the row is written as `status: error` and is not counted as a model failure.